Updating the gap tracker is the last step for a proposed policy change, and it happens only once the change has been both applied and approved. Four steps come earlier: making sure the redraft was made against the current approved policy version, checking the rule's status and effective date through the Federal Register docket or outside counsel, obtaining the policy owner's review, and going through the policy-change approval process. `/regulatory-legal:policy-redraft`, a skill in Anthropic's claude-for-legal repository, puts these five steps in its memo as the before-applying checklist.